While writing onboarding notes for new hires, a team lead gets stuck explaining two kinds of reusable instructions in Claude Code that seem to overlap. He also wants to tell people how to pick between steadier and newer updates.

Claude Code 2.1.3 addressed both points. It merged slash commands and skills, and the changelog gives the reason as "simplifying the mental model with no change in behavior." His notes can treat the two as one concept, and the merge itself changed nothing about how they behave. The same release added a release channel toggle to the `/config` command, with two choices: `stable` or `latest`. To switch channels, a new hire runs `/config` in Claude Code and sets the toggle to one of those two values.